Owner is the Claude for Government role that lets you manage your organization's users, seats, and settings. Primary Owner is the same as Owner with a few additional safeguards. Both differ from the User role, which can use Claude but administers nothing. Your own role is listed in the Role field of the Account tab.